**Q: Got the backup, got the key. What has to happen before I load it into Postgres for self-hosted Claude Managed Agents?**

Stop your clients first, along with any workers that you started yourself. Next, create a separate database for the backup, named after your current one with `_restored` appended. Loading there means that a failed load can't harm your current database.

Lock the new database down as soon as it exists. Any PostgreSQL role can connect to a new database and read its live session text. If your current database restricts `CONNECT` or has default privileges, repeat those settings on the `_restored` database right after you create it, and then load the backup.